**Review thread: four objections to counting tokens on every chat turn**

A developer proposed calling the Claude API's token counting endpoint before each turn of a chat that uses thinking. The Python SDK call, with the thinking text and signature abbreviated, was:

```python
import anthropic

client = anthropic.Anthropic()

response = client.messages.count_tokens(
    model="claude-opus-5-6",
    thinking={"type": "adaptive"},
    messages=[
        {"role": "user", "content": "Is 91 a prime number?"},
        {
            "role": "assistant",
            "content": [
                {"type": "thinking", "thinking": "...", "signature": "..."},
                {"type": "text", "text": "No, 91 is 7 times 13."},
            ],
        },
        {"role": "user", "content": "What about 97?"},
    ],
)
print(response.json())
```

**"Will the endpoint accept a thinking block?"** Yes. A prior assistant turn can hold a `thinking` block with its `signature`, followed by a `text` block. The reply is one total, shaped like `{ "input_tokens": 88 }`.

**"An extra call per turn adds to the bill."** It does not, because token counting is free to use.

**"It halves our message throughput allowance."** Counting and message creation have independent rate limits, and usage of one is not charged against the other. Counting has its own ceiling in requests per minute: 5,000 on the Start tier, 10,000 on Build and 20,000 on Scale. Higher limits can be requested.

**"If we add `cache_control` blocks, the count warms the prompt cache for the real request."** This assumption is wrong. The blocks are permitted in a counting request, but the estimate is made without caching logic, and prompt caching occurs only during actual message creation.